A high school computing teacher named Mrs. Okafor plans to set up an AI agent project live in front of her class and wants to know what she will be asked, and in what sequence. The `/new-sdk-app` command in the agent-sdk-dev plugin, from Anthropic's claude-plugins-official repository, scaffolds Claude Agent SDK applications and fixes both points.

It instructs Claude to ask one question at a time and wait for the response before asking the next, because this makes it easier for the user to respond. The first question is language: "Would you like to use TypeScript or Python?" Project name comes second, agent type third, starting point fourth and tooling choice fifth. Claude skips any question that the user has already answered through arguments, so Mrs. Okafor can shorten the demonstration by typing the project name with the command.